A sales enablement lead watches a rep type one short question into the company's new AI tool, read the reply, type another, and finally shrug: "It's the same as what we had." The rep then builds the account plan by hand.

The rep is using Claude Cowork as if it were Chat. In a chat, users collaborate, prompting back and forth toward an answer. In Claude Cowork, available on paid Claude plans, users delegate and receive a deliverable. Without enablement, people may treat the two as indistinguishable.

The training program therefore needs to build the habit of delegation: describing a task, providing context and tools, and coming back to finished work. For this rep, practice means describing the account plan wanted, supplying call notes and the relevant connected apps, and returning to review the completed document.